The same translation-checking script for a mobile game runs in two places: on a developer's desktop while he edits it, and in the build pipeline after every merge. He had planned to authenticate both to the Claude API in the same way.

The recommended approach differs by where the code runs. For local development, signing in with the CLI is recommended. Once the `ant` CLI is installed, the command is:

```bash
ant auth login
```

It opens a browser for sign-in, and afterward the SDK and the CLI use those credentials automatically unless `ANTHROPIC_API_KEY` is set.

The build pipeline is a different case. Code that runs in CI, or on a server with an identity provider, should use Workload Identity Federation instead. His desktop therefore gets the CLI sign-in, and the merge job gets Workload Identity Federation.